**Q: Server won't start after upgrading self-hosted Claude Managed Agents from 0.16.0. Our `ANTHROPIC_BASE_URL` has an `@` in the path. Related?**

Likely so. On upgrades from 0.16.0 or earlier, an `@` that comes after the host blocks startup. Encode it as `%40`. Do the same in the server's AWS endpoint and in a credential profile's `base_url` if they contain one after the host.

Check each `issuer_url` as well, because an `@` after the host there also keeps the server from starting. The remedy differs for issuers: ask your identity provider for an address that has no `@` in that position.